**I've honestly never touched Claude and I'm a bit nervous. Will I be lost in Claude Academy's AI Fluency course?**

Newcomers to Claude can take "AI Fluency: Framework & Foundations." Each exercise comes with clear guidance to help you get started, so earlier experience with Claude, Anthropic's AI assistant, is not needed. To set up, go to claude.ai and create a free account; the course activities require no paid subscription. The course examples feature Claude, and you will practice by working directly with a language model as the lessons go on. If you are already comfortable with another AI chatbot, you may use that one for the exercises instead.